A developer of a spreadsheet automation product built her own escalation path. When the quick model gets stuck, her code copies the history into a second request to a stronger model, then splices the answer back into the first conversation. The glue code keeps breaking.

The advisor tool on the Claude API (beta, header `advisor-tool-2026-03-01`) performs these steps on Anthropic's side. The executor is the faster model doing the task, and the advisor is the higher-intelligence model it consults. When the executor calls the tool, Anthropic runs the advisor server-side in a separate inference pass and hands it the executor's transcript as quoted context. The advisor's response comes back to the executor as an `advisor_tool_result` block. The executor then keeps generating, informed by the advice.

She enables this by listing a tool with type `advisor_20260301`, name `advisor` and the advisor's model ID in `tools`.